**Q: How do I tell the Claude API which workspace to archive? Does the ID go in a JSON body?**

The ID goes in the URL. Archive Workspace, an endpoint in the Claude API's beta organization API, has exactly one path parameter, `workspace_id`, and it is a string. That value identifies the workspace being archived. It sits between `workspaces/` and `/archive`, and a workspace ID looks like `wrkspc_01AbCdEfGhJkLmNpQrStUvWx`:

```
POST /v1/organizations/workspaces/wrkspc_01AbCdEfGhJkLmNpQrStUvWx/archive
```

In a shell command you can keep the ID in a variable and write the URL as `https://api.anthropic.com/v1/organizations/workspaces/$WORKSPACE_ID/archive`. No JSON body is needed to name the workspace.